Authoritative documentation for Zoom's `@zoom/rivet` package is spread over two hosts. On developers.zoom.us, the path /docs/rivet/ holds the product docs and /docs/rivet/javascript/ holds the JavaScript docs. On zoom.github.io, the page rivet-javascript/modules.html is the TypeDoc reference. These three are the links placed under the heading "Canonical Documentation" in the Zoom plugin's Rivet Reference Map, found in the GitHub repository anthropics/knowledge-work-plugins.